# MCP Proposal SEP-2164: One Error Code for a Missing Resource

The Model Context Protocol (MCP) reports failures as JSON-RPC errors, each carrying a numeric code. SEP-2164, titled "Standardize Resource Not Found Error Code", is the MCP proposal that settled which number a server sends when a client asks for a resource that does not exist. It was created on 2026-01-28, belongs to the Standards Track, and has reached Final status.

At the time of writing, the MCP specification recommended `-32002` for this case. The proposal found two faults with that state of affairs. The first concerned the number itself: `-32002` sits inside the JSON-RPC "server error" range, `-32000` to `-32099`, which is set aside for implementation-defined errors and is not meant to carry protocol-level semantics. The second was practical. The MCP SDKs did not agree on a code, so clients could not reliably detect a resource-not-found condition across implementations, and any client that had to tell it apart from other errors had to handle every variant.

SEP-2164 answered both faults with a single rule. If the requested resource does not exist, an MCP server MUST return a JSON-RPC error with code `-32602`, the standard code named Invalid Params. Replacing `-32002` with `-32602` brought the MCP specification into line with the JSON-RPC standard.

Final status affects how the proposal should be read. SEP-2164 is preserved as a historical record of the design as it was accepted, and protocol changes made after finalization do not appear in it. The current MCP specification and its changelog hold the authoritative requirements.